A solar-installer quoting app will keep its Claude data in the company's own bucket, encrypted with the company's own key. The key is created and registered with Anthropic, and the developer is unsure whether the bucket or the key gets hooked up next.

Storage comes first. On Claude Platform, when a workspace receiving a customer-managed key will use customer-owned storage, a storage destination must be connected to the organization under **Storage destinations** before the key is attached. If the workspace uses Enterprise Frontier Safeguards (EFS, in beta), the EFS setup steps for Claude Platform apply. An Organization Admin then selects the key under **Encryption key** on the Claude Console's Data retention page and saves, which is permanent.

Had the app stayed on Anthropic-managed storage, the job would be shorter: once the key is attached, nothing more is needed.